**A refusal with nowhere to be routed**

Server-side fallback on the Claude API needs a model to hand a refused request to, and in one configuration that model may not exist. Some refusal categories come with no recommended model under default routing, so refusals in them can still be returned to the caller. When a refusal slips through, check how server-side fallback is configured: this gap applies when the setting is `"default"`.